The rollout schedule for Claude API errors in `limited` cloud sandboxes, part of Claude Managed Agents (beta header `managed-agents-2026-04-01`), turns on December 14, 2026. Until that day, the only errors in force are those marked "already fails". From that day, the remaining errors reach sandboxes in stages, not all at once. A restricted call that returns success today is therefore still due to be rejected, and it should be moved out of the sandbox regardless.